`bypassPermissions` is the Claude Agent SDK permission mode that bypasses permission checks, so tools run without permission prompts. It has two exceptions. The first is the set of actions that no mode auto-approves. The second applies outside a cloud session and covers custom tools that the application marks `always_ask`. This mode should be used with caution.